**Where do I see which hosts a vault credential's secret gets substituted on?**

With the Anthropic Terraform provider (public beta), read `auth.environment_variable.networking` on the `anthropic_beta_vault_credential` data source. It describes the outbound hosts on which the secret value is substituted, through two nested attributes.

The first, `unrestricted`, has no fields at all. The second, `limited`, has a single field, `allowed_hosts`. That field is a List of String naming the destination hosts of the outbound requests that the credential's secret is substituted into. The full path to the host list is `auth.environment_variable.networking.limited.allowed_hosts`, and it is read-only on the data source.